**Will our Claude Enterprise integration break when the admin who made its key leaves?**

*Our IT lead created the Admin API key and is moving on next month. I assumed it dies with their account, or times out eventually.*

Neither happens. An Admin API key is owned by the organization, with no tie of ownership to the individual who created it, and a key created in claude.ai has no expiry.

Removing your IT lead from the organization ends their personal access, and so does deprovisioning them through your identity provider, but the keys they created carry on working. A role downgrade has no effect on those keys either: each remains active with the scopes it started with. Since anyone holding a copy of the secret can still use it, replace the key during offboarding.